**Q: Can't I just print the Claude Code plugin hint on every run, unconditionally? Seems simpler.**

Don't print it unconditionally, because people who run your CLI by hand would see a raw `<claude-code-hint />` line on stderr. That tag is the marker that asks Claude Code to offer an install prompt for your official-marketplace plugin, and it is meant for runs inside Claude Code.

Emit it only when the `CLAUDECODE` or `CLAUDE_CODE_CHILD_SESSION` environment variable is set. All Claude Code versions set `CLAUDECODE`, while `CLAUDE_CODE_CHILD_SESSION` needs v2.1.172 or later. `CLAUDECODE` is also present in the integrated terminals of IDE extensions, so a person running your CLI there can still see the tag if you check only that variable.